Two deletion requests land on a product counsel's desk on the same morning, one from São Paulo and one from Manchester. He cannot assume the same rules cover both. For requests from individuals about their personal data, known as data subject requests, the compliance-check skill in Anthropic's Legal Productivity Plugin puts three questions in the second step of intake. Where is the data subject located? Which laws apply based on the organization's presence and activities? What are the specific requirements and timelines? The answers matter because deadlines differ: the skill lists 15 days for a substantive response under Brazil's LGPD and 30 days under the UK GDPR. It also cautions that regulatory requirements change frequently and should be verified with authoritative sources.